**Blast radius question: can I copy the workspace names out of Anthropic's key failure email and call that the affected list?**

That list can be incomplete. The email names workspaces that your key management service (KMS) recently refused, but it might leave some out. The `external_key.failed` event from organization webhooks (beta, Claude API) won't fill the gap either. It names no workspace, because several workspaces can use one customer-managed encryption key.

Build the list yourself:

1. List your workspaces with `include_default=true`.
2. Keep those whose `external_key_id` matches the key's ID, which is the `ekey_` value in the event's `data.id`.

That gives you every workspace that uses the key. To learn which ones are failing, send a Messages API request in each.